A koi pond, a departure board, paper gardens or a starfield drawn in braille dots can be painted as an animated backdrop behind the Claude Code desktop window. These belong to a set of twenty scenes, which also includes halftone sunrises, pen-plotter tides, a night reef and a lagoon seen from above. The choice can apply to a project or to a single session. The set comes from Theme examples, an Apache License 2.0 plugin found at `plugins/theme-examples` in the GitHub repository `anthropics/claude-plugins-official`.